A support lead notices that her company's entry in the Claude directory describes its MCP connector with outdated wording. She has put off correcting it, afraid the entry would disappear while Anthropic looks at the change.

The connector's status in the Claude directory developer portal, at claude.ai/directory/manage, is **Published**, which means it is live in the directory. When an edit is submitted for a published connector, the live listing stays until the edit is approved, so the correction doesn't take the entry down during review.

To follow the change, she reads the card at the top of the connector's page, which says whether the edit is in review. This applies to published connectors; editing an **Approved** connector before publishing returns it to draft.